# Advice column: "My approver went to lunch"

**Question.** We run a Claude Managed Agents session (beta, header `managed-agents-2026-04-01`) with async tools, and a person confirms `bash` calls. Yesterday a call arrived with `evaluated_permission` set to `ask`, the approver left for an hour, and her laptop dropped the event stream. Our client also locked the message box the whole time. What should we change?

**Answer.** Three habits from sessions without async tools are at work here. With the setting on, the agent keeps working while its calls are open, and a call that waits on you doesn't stop its other work.

First, the shell didn't hold still for that hour. Its state can change while a `bash` call waits for confirmation, so the approver should judge the command with that in mind before the client sends the `user.tool_confirmation` event. An approval holds one call, not the whole agent.

Second, unlock the message box. At `requires_action`, the client can send a message while calls are open. Don't treat that idle state as a pause that lasts until you've answered everything, either. The thread can return to `running` after some of your answers, or without any input from you.

Third, fix the reconnect. If your client resumes from the newest event and skips the earlier ones, it misses the calls that the agent made during the gap. Those calls need answers. The server can also hold back a call until you answer others, so answer each one without waiting for more to arrive.

In Java and PHP the permission field is `evaluatedPermission`, and in C# and Go it's `EvaluatedPermission`.